**Choosing a column type in the corporate-legal `tabular-review` skill**

In the `tabular-review` skill of Anthropic's `corporate-legal` plugin (repository `anthropics/claude-for-legal`), each column of the review table has a type that constrains its answer format. The purpose is to keep a column's meaning constant from row to row, since free text drifts and types hold. These questions lead to one of the seven types.

- **Do the exact words matter?** Use `verbatim`, which returns a character-for-character quote. It suits defined terms and operative clause language.
- **Does the answer fall into a fixed set?** Use `classify`, which returns one value from a list the user defines: yes/no, present/absent, or clause variants such as "sole consent" / "consent not unreasonably withheld" / "silent".
- **Is it a point on the calendar?** Use `date`, which returns an ISO date, for an effective date, an expiration or a termination notice deadline.
- **Is it a span of time?** Use `duration`, a number plus a unit, for term length, notice period or survival period.
- **Is it money?** Use `currency`, a number plus a currency code, for caps, thresholds, fees and purchase price references.
- **Is it a plain figure?** Use `number`, a bare number, for counts, percentages and page references.
- **Does nothing above fit?** Only then use `free`, a short free-text summary. The skill says to use it sparingly because it is the type that drifts.

One requirement applies to six of the seven types. Under the skill's "verbatim rule", every column that is not `verbatim` also captures, in a companion field, the exact quote from the document that supports the answer. The cell is the interpretation and the quote is the evidence.